Skiers at a mountain resort expect a conditions report at dawn, written by an agent on a daily schedule. Twice this season the page stayed blank. One morning no run began at all, and on another the agent's login to an outside tool had lapsed. The developer heard about both from guests.

Claude Managed Agents (beta) has webhooks for each failure. Scheduled runs that fail to start a session are reported by `deployment_run.failed` and `deployment.paused`. MCP OAuth credentials that cannot refresh are reported by `vault_credential.refresh_failed`.

```
deployment_run.failed
deployment.paused
vault_credential.refresh_failed
```

Subscribing to all three lets the developer route a failed start or a failed credential refresh to whoever is on call. The handler should verify the signature on each delivery, and the developer should keep in mind that a webhook delivery can be missed.